**Q: New admin here. We turned on SCIM directory sync so that accounts come over from our identity provider automatically. Where can I see who has actually come across to Anthropic's side?**

Click "Manage SCIM" and view the Directory. The button is in the User provisioning section, next to SCIM directory sync: look under Organization and access settings in Claude, or Identity and access settings in Claude Console. The Directory lists the users synced from your Identity Provider, and those users will be provisioned to Claude or Console. SCIM is available for Enterprise plans and eligible Console organizations, and not for Team plans.